**Memory store access on the Claude API versus Amazon Bedrock**

Memory stores (beta) give Claude Managed Agents persistent text documents, and the route to them varies by platform. On the Claude API, an attached store is a directory in the sandbox that the agent reads and writes with the standard agent toolset. Each such operation shows up in the session's event stream as ordinary `agent.tool_use` and `agent.tool_result` events for whichever tool touched the mount. Amazon Bedrock mounts no directory; there the agent goes through memory tools that the service runs.